**Model lists in Claude apps versus provider limits**

The model lists in Claude Desktop on 3P (Claude Desktop on a cloud provider) and in Claude Code set what users can pick in those apps. They aren't hard limits, which must be set at the cloud provider. Sessions on a cloud provider authenticate against that provider, and its access policies govern them. For the same reason, removing a user from the console doesn't end that user's access to the provider.